An agronomy lab inherited an assistant that rewrites analysis scripts, runs them on crop-yield data, and keeps going through very long sessions. It was built on Claude Sonnet 4, and its loop recognizes only a few reasons for a response to end.

Moving this Messages API code to Claude Sonnet 5.6 involves two steps that are listed only for Claude Sonnet 4. The developer updates the text editor tool, which handles the script edits, and the code execution tool, which runs them. The loop also has to handle the context window stop reason, so it gains a branch for that case where it reads `stop_reason`.

These come on top of the other Claude Sonnet 4 changes: thinking budgets, sampling parameters, prefill and forced tool use return errors on Claude Sonnet 5.6. The Claude Sonnet 4 steps also cover earlier Sonnet models, such as Claude Sonnet 3.7.